**Claude Code projects combine cloud sessions and Remote Control**

A project in Claude Code brings together two ways of running work. Its threads run in the cloud, as cloud sessions do. When you ask for a thread on your computer, the project uses Remote Control, the feature that connects claude.ai/code or the Claude mobile app to a Claude Code session on your machine, to run that thread there. Local execution in a project happens at your request.